**Is there a special flow for making a replacement key?**

*Asked:* I went hunting for some dedicated "replacement" wizard for the key that manages our Claude organization. How am I supposed to produce the successor?

*Answered:* Make it exactly as you'd make any new Admin API key for your kind of organization. If you manage the organization in the Claude Console (`platform.claude.com`), create a new Console Admin API key. If it's Claude Enterprise, create a new Enterprise Admin API key in claude.ai: open **Organization settings** > **API**, click **Create key**, name it, select its scopes, and copy the secret, which is shown in full only once. That needs the primary owner or organization owner role. One exception: replacing a key that reads other organizations too is handled under Centralized Management. After creation, switch your program over, check its calls, and delete the old key.